**Worked example: telling a pilot from a rollout in Anthropic's life sciences approach**

Anthropic's Enterprise AI Transformation Guide for Life Sciences describes AI adoption in three steps: lay the foundation, launch a pilot, and scale impact. Two hypothetical situations show how the second and third steps differ.

*Situation A.* A life sciences company has finished its foundation work and is deciding which small set of AI projects to try first. This belongs to "Launch a pilot." Anthropic says pilots should be carefully chosen, and it describes them as showing value quickly while building real expertise. The company can therefore ask two questions of each candidate project: whether it would show value soon, and whether the team running it would gain real expertise.

*Situation B.* The same company later finds that one of its pilots succeeded and wants other parts of the business to use it. The company has reached "Scale impact." At this step, successful pilots expand across the business, and Anthropic names structured rollout programs and centers of excellence as the means. Success is the condition for expansion, so a pilot that did not succeed is not what this step describes.

For accounts of real organizations, the guide features teams at four of them: Bluenote, Biomni, FutureHouse, and Novo Nordisk. Anthropic presents them as teams that put AI to work to drive better scientific and regulatory outcomes.